**I'm new to the Compliance API. To download a Code Artifact version, do I put the Artifact's title in the `artifact_id` spot?**

No, `artifact_id` takes the Artifact ID. It is a string in the form of a tagged ID, and an example value is `cart_abc123`. In the Download Code Artifact Version Content endpoint it fills the first placeholder of the path, so a request for that example Artifact would go to:

```
GET /v1/compliance/apps/code/artifacts/cart_abc123/versions/{version_id}
```

You still need to supply the `version_id` of the version you want. The Artifact ID shows up again in the response: the file name in `Content-Disposition` begins with it, as `{artifact_id}-{version_id}.txt` for a single file or `{artifact_id}-{version_id}.zip` for a ZIP archive.